**Two engineers on a coding agent's last few points**

**Priya:** Our agent runs Claude Opus 5.5 at its default effort, `medium`. I want a higher pass rate. Should we move to Claude Fable 5.2?

**Tomás:** Possibly, though Fable 5.2 is meant for demanding reasoning and long-horizon agentic work, or for when the newest Opus at higher effort still misses in your evals. We haven't raised effort, the setting for how much the model thinks.

**Priya:** Does raising it help much?

**Tomás:** Anthropic measured it on 463 of the 478 problems in its SWE-bench Pro subset, which isn't comparable to the public leaderboard. Opus 5.5 went from 93.1% at its default, to 95.5% at `high`, to 96.5% at `xhigh`. Cost per solved task was $0.22, $0.30 and $0.75 USD.

**Priya:** And Fable 5.2 on the same problems?

**Tomás:** At `high` it solved 96.3% for $1.39 USD, so Opus 5.5 at `xhigh` was level with it for a little over half the cost. At `low`, Fable 5.2 solved 94.6% for $0.39 USD. That beats Claude Fable 5.1 at its default, 92.4% for $1.17 USD, at about a third of the cost.

**Priya:** Is there a result where Fable 5.2 scored above Opus 5.5 at the same effort?

**Tomás:** On Anthropic's internal agentic-coding benchmark, with both at `medium`, Fable 5.2 scored 88.9% in a single run for $1.34 USD per attempt. Opus 5.5 scored 86.6% for $0.84 USD per attempt.

**Priya:** Then we run our evals on Opus 5.5 at `high` and `xhigh` first.

**Tomás:** Agreed. If they fall short, we check Fable 5.2's data retention requirements before trying it.